**Sending a base64 PNG with the Anthropic Python SDK**

*I have a PNG encoded as a base64 string. Where does it go in the call to Claude?*

It goes in the `data` field of an `image` content block. Make the user message's `content` a list, put the image block first with source type `base64` and a `media_type`, then add your question as a text block. This example uses `claude-opus-5-6`:

```python
import anthropic

image1_data = "iVBORw0KGgoAAAANSUhEUgAAAAEAAAABCAIAAACQd1PeAAAADElEQVR4nGP4z8AAAAMBAQDJ/pLvAAAAAElFTkSuQmCC"

client = anthropic.Anthropic()
message = client.messages.create(
    model="claude-opus-5-6",
    max_tokens=1024,
    messages=[
        {
            "role": "user",
            "content": [
                {
                    "type": "image",
                    "source": {
                        "type": "base64",
                        "media_type": "image/png",
                        "data": image1_data,
                    },
                },
                {"type": "text", "text": "Describe this image."},
            ],
        }
    ],
)
print(message)
```

Swap in your own string for `image1_data`. Because base64 embeds the image in the request body, nothing has to be hosted or uploaded beforehand.